A research director named Tomasz prints company summaries for his Monday meeting. He wonders how long each one will run, and what disappears when a company has too much material to fit.

He uses the tear-sheet skill in the S&P Global plugin (GitHub repository anthropics/financial-services). Its Equity Research Tear Sheet, a compact snapshot for investment analysts, defaults to 1 page. The skill's reasoning is that equity research tear sheets are conventionally single-page and "density is the point." If Tomasz asks for more space, the skill tells Claude to extend the document to 2 pages.

The sections are listed in priority order, beginning with Company Header, Business Description, Valuation Snapshot and Consensus Estimates. When the sheet is constrained to one page, sections are cut from the bottom of that list, so those four are the last to go.